The internal-use profile is one of two user profiles that a platform maintains for a customer who serves Claude to their own customers. Set up by the onboarding steps for internal use only, it accompanies requests sent through a workspace with Enterprise Frontier Safeguards (EFS) on. Its counterpart accompanies the downstream customers' requests through the workspace without EFS, and those customers are treated together as one customer without EFS. The platform records which profile serves which purpose.